`BetaPluginShare` is the object in the `data` array returned by List Plugin Shares (`GET /v1/organizations/plugins/{plugin_id}/shares`) in the Claude API's Plugins API for Claude Enterprise organizations. It has four fields: `type` (always `plugin_share`), `granted_at`, `plugin_id` and `target`. The `target` has type `organization` for every member, type `rbac_group` with an `rbac_group_id`, or type `organization_member` with the member's `user_id`.

```json
{
  "granted_at": "2026-03-14T09:26:53.589793Z",
  "plugin_id": "plugin_01JyHfbRkZvD1gW7oTqXc3Ne",
  "target": {
    "type": "organization"
  },
  "type": "plugin_share"
}
```